**Q: Our nightly job runs Claude Code under my organization sign-in. I figured unattended jobs keep working forever once I've logged in. Right?**

A: No. The sign-in to an organization that manages Claude Code from the Enterprise Admin Console ends, and a scheduled job or CI job that runs under a developer's sign-in can't start Claude Code after that. The job gets the same message that a developer would get, and exit code 1.

With Claude Code 2.1.347 and later, the job's output shows the sign-in's end date in advance, so you can look for it there. To avoid the failure, run `claude auth login` again in the job's account about every three weeks, or sign out and run the job with a provider and managed settings on its computer.